**Marking a Go tool definition for programmatic tool calling**

To opt a custom Claude API tool into programmatic tool calling from Go, put the string `"code_execution_20260120"` in a string slice on that tool's definition. The Anthropic Go SDK has a field on `ToolParam` for this slice, typed `[]string`, and its name is `AllowedCallers`. No beta header is involved.

```go
{OfTool: &anthropic.ToolParam{
    Name:           "lookup_order",
    InputSchema:    anthropic.ToolInputSchemaParam{Properties: map[string]any{"order_id": map[string]any{"type": "string"}}, Required: []string{"order_id"}},
    AllowedCallers: []string{"code_execution_20260120"},
}},
```